**Do I refer to a Claude Enterprise tag key by its name or by its `tkey_` identifier when calling the Admin API?**

That depends on the task. Each project tag key object (project tags are in beta) carries both fields, and they serve different requests. Send `key`, the name such as `cost_code`, when you set or remove a project's tags. Send `id`, such as `tkey_011CApj74oBi3YEPAowfXi4W`, when you add a value to the list that the tag key keeps. In the Python SDK, adding a value therefore takes the `id`:

```python
client = anthropic.Anthropic()

tag_value = client.beta.organization.apps.project_tag_keys.values.create(
    "tkey_011CApj74oBi3YEPAowfXi4W",
    value="CC-4410",
)
```

Everyone in your organization can see tag key names and values, so keep sensitive information out of them.